To tell which call, session, environment, or agent consumed model usage on a self-hosted Claude Managed Agents server, have the server fill a request header with the matching ID. The model call's ID comes from `request_id`, the session's from `session_id`, and the ID of the session's environment from `environment_id`. For the agent, `agent_id` reports the session's agent, and a subagent's calls report that same ID. These labels support metering by agent or person. Each is written as `{ from: <source> }`, for example `{ from: environment_id }`, as a header's value in `inference.headers`.